**What's in `reference/examples/example-report.md` under the review-reputation skill?**

That file is a worked example report for the review-reputation skill, part of the small-business plugin in Anthropic's knowledge-work-plugins repository on GitHub. It follows a sample business, Okonkwo Mechanical, whose owner Ray Okonkwo asks: "What are people saying about us? Our Google rating dropped and I don't know why." In the scenario HubSpot, PayPal and Gmail are connected and Shopify is not. The Google reviews come from an export Ray downloaded, and Yelp is read from the web. The file then shows the report the skill produces to answer both halves of his question, covering Apr 28 to Jul 27, 2026. Its full path is `small-business/skills/review-reputation/reference/examples/example-report.md`.